The constructor of `RefusalFallbackMiddleware` takes a list of fallback models, and the `'model'` value has to be the model ID used by the provider that the client talks to. This Anthropic PHP SDK class retries refused `->beta->messages` calls on Claude providers lacking server-side fallback support, except with `MantleClient` and `Foundry\Client`, where the retry is written manually.

```php
use Anthropic\Lib\Middleware\RefusalFallbackMiddleware;

// $providerModelId: this provider's ID for the fallback model (claude-opus-4-8)
$middleware = new RefusalFallbackMiddleware([['model' => $providerModelId]]);
```

The resulting object goes into the client's `requestOptions` under `'middleware'`.